**Q: I grouped our Claude usage report by API key, and some rows have `api_key_id: null`. Every request needs a key, so is my query broken?**

Your query can be correct and still return that. API usage from playground in the Claude Console isn't associated with any API key, and the same holds for usage from the legacy Anthropic Workbench that came before it.

The legacy Usage and Cost API for Claude Console organizations therefore reports `api_key_id` as `null` for that traffic. Grouping `/v1/organizations/usage_report/messages` by the API key dimension doesn't change this, because there is no key to attribute it to. Make sure your parsing code accepts a `null` in that field, and keep those rows if you want totals that include playground usage.